Every call from a horoscope-style newsletter writer began failing with a 400 error on the day its developer moved to Claude API version `2026-10-21`. The prompts and the model were unchanged. An old helper function was still attaching randomness settings to each request.

API version `2026-10-21` accepts none of the three sampling parameters: `temperature`, `top_p` and `top_k`. This holds for all Claude models, so switching from Claude Sonnet 5 to Claude Haiku 4.5 doesn't help. Picking a different number doesn't help either, because no value is allowed.

The fix is to delete the fields from the request body:

```json
{
  "model": "claude-sonnet-5",
  "max_tokens": 2000
}
```

The messages are omitted from this snippet. Only the earlier version, `2023-06-01`, takes sampling values, within limits that depend on the model.